**Q: We added Box-Windows and Box-macOS for Claude Desktop, and some people are seeing both. I thought the app would work out the right one from the operating system?**

The choice depends on the user's group, so you set it with per-group permission policies. For Claude Desktop on third-party inference, the policy for your group of Windows users selects `Box-Windows`, and the policy for your group of Mac users selects `Box-macOS`. Each policy also has to select the other servers that its group needs.

Next, check the group membership of the people who see both. A user who is in neither group, or in both groups, gets both entries. Put each user in the group for the operating system that they use.